**MCP connector: headers for a server that joins late (beta)**

The MCP connector links Claude API requests to MCP servers, and a server can be brought in after a conversation has started. Its `mcp_toolset` is defined in a `tool_addition` block, the system-message block that gives Claude tools mid-conversation. Two beta headers are required together. One is always `inline-tools-2026-09-15`. The other is a choice between `mcp-client-2026-09-15` and `mcp-client-2026-11-21`. Platform support for these headers should be confirmed for the platform in use.